Send only hosts with the `allow` action to the beta Claude Tag API (Claude Enterprise organizations only), and the reply shows what was filled in. Under `match`, beside `hosts`, you get `ports: [443]`, `methods: ["GET", "HEAD", "OPTIONS"]`, and null values for `path_patterns` and `condition`. The other top-level fields are an `apr_` `id`, `bundle_id`, `action`, `read_only`, `created_at`, and `updated_at`. The object is a Claude Tag Bundle's domain entry, and its `type` value is `bundle_domain`.